**Q: One of our headers has a different value for each user. How do I handle that in Claude Desktop on 3P, and what happens if the same header is also in `inferenceCustomHeaders`?**

Keep per-user values and tokens out of `inferenceCustomHeaders`, which is plain configuration for routing and tenant headers. In Claude Desktop on 3P (third-party mode), have the executable set in `inferenceCredentialHelper`, the credential helper script, print JSON that includes a `headers` field:

```json
{"token": "...", "headers": {"Name": "Value"}}
```

The app adds those headers to each model request. If a header from the script conflicts with one defined in `inferenceCustomHeaders`, the helper script's header wins.